# How to call Acknowledge Work directly on the Claude API

Acknowledge Work is a beta Claude API endpoint for self-hosted environments, where a work item is a unit of work executed in a self-hosted sandbox. The pre-built environment worker in the SDKs and CLI calls it automatically, so a manual call is not required. The steps below show the raw request.

**1. Gather the two path parameters.** The route is `POST /v1/environments/{environment_id}/work/{work_id}/ack`. Both `environment_id` and `work_id` are strings. Put them in the shell variables `ENVIRONMENT_ID` and `WORK_ID`.

**2. Send a POST with no body.** Everything the call needs is in the URL and headers, and `Content-Length: 0` marks the empty body.

```bash
curl https://api.anthropic.com/v1/environments/$ENVIRONMENT_ID/work/$WORK_ID/ack \
    -X POST \
    -H 'Content-Length: 0' \
    -H 'anthropic-version: 2026-10-21' \
    -H 'anthropic-beta: managed-agents-2026-04-01' \
    -H "Authorization: Bearer $ANTHROPIC_API_KEY"
```

**3. Confirm which item came back.** A 200 response contains a `BetaSelfHostedWork` object. Its `type` is always `"work"`. Its `id` is the work identifier, which looks like `work_...`, and `environment_id`, which looks like `env_...`, names the environment that owns the item.

**4. Find the session.** The `data` field describes the actual work to be performed. It is a `BetaSessionWorkData` object with `type` set to `"session"` and its own `id`, a session identifier of the form `session_...`. The response therefore holds two fields named `id`: the top-level one identifies the work item, and `data.id` identifies the session.